**After an automatic spend limit raise gets undone, what limit does the person go back to?**

Check `auto_raise.reverts_to` on their row from the Claude API's List Effective Spend Limits endpoint (`GET /v1/organizations/spend_limits/effective`, beta, Claude Enterprise organizations only). The outcome depends on what existed before the raise.

If the member already had a per-user limit, the revert puts the earlier amount back:

```json
"reverts_to": {
  "amount": "50000",
  "type": "amount"
}
```

If the member had no per-user limit for that period, the revert deletes the raised limit, and any inherited limit takes effect again:

```json
"reverts_to": {
  "type": "inherited"
}
```

The second variant's `type` is always `inherited`.